**Q: Why did the MCP project bother writing formal rules about where people talk?**

SEP-994, the Model Context Protocol (MCP) communication proposal created on 2025-07-17, argues that clear guidelines become essential as the community grows, and it names four goals:

- **Consistency:** every contributor knows where and how to communicate.
- **Transparency:** project decisions are visible and accessible.
- **Efficiency:** each discussion is directed to the most appropriate channel.
- **Security:** sensitive issues have proper processes for handling them.

These four goals are the stated motivation for the proposal's framework of official contributor channels, usage guidelines and public decision records.